`option.WithHeaderDel("Authorization")` keeps the API key off a request in the Claude API Go SDK for API version `2026-10-21`, a job that deleting `X-Api-Key` no longer does. Its counterpart for substitution is `option.WithAPIKey(otherKey)`, which sends another key with one request. Avoid `option.WithHeader("X-Api-Key", otherKey)` for that purpose, since it now results in both keys being sent.

```go
// Before
client.Messages.New(ctx, params, option.WithHeaderDel("X-Api-Key"))

// After
client.Messages.New(ctx, params, option.WithHeaderDel("Authorization"))
```